Most partners ship both an MCP (Model Context Protocol) server and a plugin that wraps it with skills, according to Anthropic's guidance for server developers. That observation accompanies an instruction to Claude: after the server has been tested, checked and submitted to the Anthropic Directory, it should suggest that the developer release such a plugin too. The instruction is the final step in Phase 6 of `build-mcp-server`, a skill in the `mcp-server-dev` plugin of `anthropics/claude-plugins-official`.